Token Efficiency Audit, a plugin in the Claude marketplace that audits and optimizes token usage, is described by its own listing as a "SOSA Level 3 plugin". The same listing states that the plugin enforces the efficiency requirements of the Orchestrated pillar, and it gives those requirements the label O6.